**Q: I've used LaTeX for twenty years. If Claude converts my notes, do I get the source, or only a finished PDF that I can't touch?**

In Claude Academy's course materials example, Claude delivered both. A math professor asked for a LaTeX chapter converted to PDF and received two files:

- `calculus-integration-chapter.tex`, the LaTeX source, with packages configured for colored boxes, professional fonts and mathematical notation.
- `calculus-integration-chapter.pdf`, the compiled 6-page result with all visual elements rendered.

The `.tex` file can be edited directly, so you can change wording or layout by hand. It can also serve as a template for additional chapters. The professor's prompt asked for both steps: craft the LaTeX document, then convert it to PDF.